# Design note: one secret script for several OAuth servers in Claude Desktop on 3P

**Context.** We manage two remote MCP servers, `wiki` and `tracker`, through `managedMcpServers` in Claude Desktop on 3P (third-party). Both providers require an OAuth client that we register ourselves, and both require its secret.

**OAuth form.** A provider-required client calls for **Bring your own client** (`oauth.mode` `byo`; we omit `mode`, which is allowed). Each entry takes `clientId` from our identity provider's app registration. A secret and `authorizationServer` belong in the object only when the provider requires the secret, which ours do. The secret comes from a helper script:

```json
{
  "name": "wiki",
  "transport": "http",
  "url": "https://wiki.example.com/mcp",
  "oauth": {
    "clientId": "<client-id>",
    "clientSecretHelper": "/path/to/secret-helper",
    "authorizationServer": ["https://idp.example.com"]
  }
}
```

**Sharing the script.** The helper receives no arguments, so it cannot be told the server that way. It normally runs with the environment variable `CLAUDE_CODE_MCP_SERVER_NAME` set to the entry's `name`. Our script wraps that variable in double quotes, matches it against `wiki` and `tracker`, and never passes it to another command. It prints exactly `{"clientSecret": "…"}`, does not prompt, and exits with code `0` inside 30 seconds.

**Delivery.** We set the entries in an MDM profile, where `clientSecretHelper` needs no user approval. The local configuration file and the Enterprise Admin Console behave the same way. A bootstrap server would require each user's approval unless machine-scoped device management set its address, a default that the `trustBootstrapDelivery` key overrides.